`diagnostics={"previous_message_id": r1.id}` is the argument that makes a second-turn call in the Anthropic Python SDK compare itself with the first, using Claude API cache diagnostics to find where the prompts diverged. Here `client` is `anthropic.Anthropic()`, `r1` is the first response (its request also included `diagnostics`), and `SYSTEM` is the same system prompt. The model and `cache_control` carry over unchanged.

```python
r2 = client.beta.messages.create(
    model="claude-opus-5-6",
    max_tokens=1024,
    cache_control={"type": "ephemeral"},
    system=SYSTEM,
    messages=[
        {"role": "user", "content": "Summarize section 1."},
        {"role": "assistant", "content": r1.content},
        {"role": "user", "content": "Now summarize section 2."},
    ],
    diagnostics={"previous_message_id": r1.id},
)
```